**Q: Thinking tokens aren't part of the answer my user reads, so they don't count toward Claude API response time, right?**

They do count. A Claude model writes its output tokens one at a time, and thinking tokens are output tokens that have to be written like any others. Whether anyone reads them makes no difference to the clock. Every token the model doesn't write, thinking included, comes off the time to finish.

That makes output length a latency lever on Claude Platform. Trimming narration, unread commentary or unneeded reasoning shortens the wait for a complete response. The size of the gain in seconds depends on the model, the workload, traffic load and the network. Time the change on your own requests, and check quality on your eval (your scored set of test tasks).